**One response, several messages (Claude Agent SDK)**

Suppose Claude calls `Read` on `auth.ts` and on `auth.test.ts` in the same response. The Claude Agent SDK does not bundle both calls into one message. It yields a separate message per content block, a block being a single piece of output such as text or a tool call. A common message ID shows that they came from the same response. The type of these messages is `AssistantMessage`, and the final text-only answer at the end of the agent loop uses it as well.